Raúl wants his agency's developers limited to three models, and he worries that someone with a modified client could simply request a fourth.

The Claude apps gateway handles this with `availableModels` in a managed policy in `gateway.yaml`. This model allowlist is enforced twice: by the Claude Code CLI and by the gateway itself at `/v1/messages`, so a patched client can't bypass it. Adding `enforceAvailableModels: true` makes the Default model option resolve inside the list.

```yaml
managed:
  policies:
    - match: {}
      cli:
        availableModels: [claude-opus-4-8, claude-sonnet-4-6, claude-haiku-4-5]
        enforceAvailableModels: true
```

Raúl should not assume the same double check for the other common keys. The `permissions` rules, `allowManagedPermissionRulesOnly`, `env`, `hooks`, and `managedMcpServers` are enforced by the CLI only, not by the gateway.